**Is there a working sample I can copy for onboarding a team?** I learn faster from real Terraform than from reference tables.

Look at `organization/federated-ci` under `examples` in the `anthropics/terraform-provider-anthropic` repository on GitHub. It sets up one team with four pieces: a workspace, a service account that has the developer role in that workspace, a federation issuer, and a federation rule. The issuer and rule together let the team's GitHub Actions workflows act as the service account on the Claude API, and no credential is stored.

Anthropic's documented adaptation of this example puts its resources on the default provider block, the one without an alias. Sign in as an organization admin before you apply it:

```sh
ant auth login --profile admin --scope org:admin
```